The chart and the side-by-side transcript view are the two optional elements of a results page built beyond `report.html` for an eval hillclimb, the process of improving a Claude app in scored rounds. A chart may be skipped, and one that is drawn plots only what was tried each round, in order. The transcript view is an extra that gets built when the user asks for it.